A support lead at a small hosting company wants @claude, the agent her team uses, to answer questions about who got paged overnight. Before connecting anything, she wants to know how much of the paging system's API the agent has notes on.

The `pagerduty` plugin in Anthropic's GitHub repository `anthropics/claude-tag-plugins` includes a skill called `pagerduty-api`. Its file `references/api.md` is an endpoint reference covering incidents; alerts; log entries; services and integrations; escalation policies; schedules and overrides; on-calls; users and contact methods; teams; priorities, tags and maintenance windows; business services and the status dashboard; analytics; and Events API v2.

Four topics are left to the skill's `SKILL.md`, under Request setup: request setup itself, auth headers, the `pagerduty()` curl helper, and the split between the REST API and Events v2. For PagerDuty's official documentation, the reference points to `https://developer.pagerduty.com/api-reference/`.